**Q: I've shipped plenty of sample code where only the main script had a license header and the config came from my own machine. Would that pass in claude-code-playground?**

A: It would miss on both counts. In Anthropic's GitHub repository anthropics/claude-code-playground, the pull request template has a pre-flight checklist, and one item states: "Every code file carries the copyright and SPDX header; the entry runs from a clean checkout with placeholder config only". The header is needed on each code file in the entry, so putting it on the main script alone falls short. The entry also has to run from a fresh checkout of the repository using nothing but placeholder configuration, which rules out relying on your own machine's config.